A music tech business operating out of Estonia without a single employee is the subject of one Code with Claude session listed on claude.com. Zero is the headcount its description gives, and Estonia is the place it names. The session's page address ends in i-built-an-entire-music-tech-company-with-claude, which spells out its title: "I built an entire music tech company with Claude".